`claude_tag_categories[]` limits `GET /v1/organizations/analytics/usage_report`, the legacy Claude Enterprise token usage endpoint, to usage from Claude Tag (Claude in Slack) in the spend categories listed. The accepted categories are `dm`, `engaged`, `monitoring`, `proactive` and `scheduled`. Usage that has no category never matches this filter. Adding `group_by[]=claude_tag_category` breaks the values out per category.

```http
GET /v1/organizations/analytics/usage_report?starting_at=2026-03-01T00:00:00Z&claude_tag_categories[]=engaged&claude_tag_categories[]=dm&group_by[]=claude_tag_category
```